A Zoom OBF (On-Behalf-Of) token is narrow in both scope and attribution. It is valid for one specific meeting ID only, and it is tied to a specific user who is attending that meeting. A ZAK (Zoom Access Key) token is broader: it works for any meeting and provides generic authentication. The bot-authentication reference in the Meeting SDK skill of the partner-built Zoom plugin (anthropics/knowledge-work-plugins) lists meeting scope and attribution among the critical differences between the two tokens.